After a freight-quote portal moved to Claude Opus 5.6 (`claude-opus-5-6`), dispatchers reported a blank panel for a while after each question, followed by the reasoning summary. The developer suspected output buffering, yet the Python loop already prints with `flush=True`, and the Claude API request correctly sets `thinking={"type": "adaptive", "display": "summarized"}` to stream a summary of Claude's thinking.

The wait comes from the model. On Claude Opus 5.6, the summary arrives after the reasoning has ended, so the code has no summary text to print until then. Claude Sonnet 5.6 behaves the same way, which means switching between those two models would leave the gap in place.

Thinking titles are the Claude Platform feature for showing status during that pause. The portal can use them to give dispatchers something to read while Claude reasons, then print the summary from the `thinking_delta` deltas when it comes.